While rebuilding throwaway test machines, Daniel runs Claude Code in `bypassPermissions` mode and often steps away from his desk. Deletions aimed at critical locations are subject to a time limit and denials, and he would prefer a question that simply waits for him.

`CLAUDE_CODE_DISABLE_DANGEROUS_RM_TIMEOUT`, available in Claude Code v2.1.281 or later, changes this. Set to `1`, it turns off the time limit and denials on critical-path removals in both `auto` and `bypassPermissions` modes. In `bypassPermissions` mode, these removals then get an untimed prompt wherever Claude Code can show one. In `auto` mode, they go to the classifier instead.

Daniel has to set it in the environment that launches Claude Code, because a copy delivered through a settings `env` block is ignored:

```bash
export CLAUDE_CODE_DISABLE_DANGEROUS_RM_TIMEOUT="1"
claude
```